Marisol runs a small catering business and talks to Claude about menus, supplier emails and staff rotas. Her spring wedding season is getting tangled up with everything else: the relevant chats are scattered among unrelated ones, and she explains the background again each time.

A project in Claude fits this. Projects are self-contained environments, each with its own chat history, its own knowledge base of uploaded documents and its own customized settings. Marisol can create one project for the wedding season, upload the documents that belong to it, write instructions for how Claude should respond, and hold all wedding-related chats there. Projects are particularly valuable for ongoing work rather than a one-off question. They help organize information, generate ideas and streamline work, whether the purpose is a professional task, a personal goal or a collaboration with a team.